**`agent.mcp_tool_result` and `session.error` in grant testing**

`agent.mcp_tool_result` and `session.error` are the session events checked in the opening tests of a workload authorization grant (beta) in self-hosted Claude Managed Agents. For test one, start a session with only the vault holding the `wag` credential, ask for an MCP tool, and confirm the tool call if it waits. An `agent.mcp_tool_result` event must carry the tool's answer. For test two, do the same with no vault: a `session.error` event must show `no credential is stored` for that MCP server's entry. Both run before agents rely on the grant.